**I'd love to build a little progress display for my Claude batch jobs. Does the API tell me how many requests have finished versus failed, or just an overall status?**

It gives you a breakdown. The response from the Claude API's Retrieve a Message Batch endpoint, `GET /v1/messages/batches/{message_batch_id}`, includes a `request_counts` object with numeric counts under five keys: `canceled`, `errored`, `expired`, `processing` and `succeeded`.

An example of the object:

```json
"request_counts": {
  "canceled": 10,
  "errored": 30,
  "expired": 10,
  "processing": 100,
  "succeeded": 50
}
```

The overall status sits beside it in a separate field, `processing_status`. Since the endpoint is idempotent and can be used for polling, your display can call it again whenever it needs to refresh.